**Two questions behind every EFS deployment for customers**

Enterprise Frontier Safeguards (EFS) lets a company that serves Claude to its own customers give eligible customers access to supported models while safety data goes to a bucket held by the company or the customer. EFS for customer traffic is in beta and covers select models only.

All deployments begin with the same one-time organization setup. The platform, meaning the company serving Claude, accepts the terms, connects its bucket and creates its workspaces. After that, the answers to two questions determine the path.

The first question concerns the product: can end users send open-ended prompts and get open-ended output? When they can, the offering is called *promptable*. This classification affects which customers must be eligible for EFS. It also has to be considered before setup begins, because approval to offer EFS does not always extend to promptable offerings. Some approved companies cannot offer EFS for one, and a company unsure of its standing should ask Anthropic first, through its account team or, lacking one, the Anthropic sales team.

The second question concerns custody: who holds the key and bucket? The bucket receives Sealed Safety Data (encrypted copies of prompts and responses), and an optional customer-managed key encrypts a workspace's data. Anthropic's recommendation is that the platform hold both, except where a customer needs their own. Two further consequences follow from custody. It decides whom a failure of the key or bucket affects, and it decides whether a customer might see parts of the platform's prompts.